The CreateSession body in Claude Managed Agents (beta) can carry several fields beyond the required `agent` and `environment_id`. They are `title`, an optional string; `async_tools`, written `{"type": "enabled"}`; `resources`, for items such as a GitHub repository; `initial_events`; `vault_ids`; `budget`; and `metadata`.

```json
{
  "agent": "agent_abc123",
  "environment_id": "env_abc123",
  "title": "Auth review",
  "async_tools": { "type": "enabled" },
  "vault_ids": ["vlt_abc123"],
  "metadata": { "key": "value" }
}
```